A consultant following multiple client threads, an in-house legal team negotiating with counterparties, and an investment banking or private equity associate handling deal flow have one thing in common: their work runs through email. Anthropic's product built for such people is Claude for Outlook. It takes the form of an Outlook add-in, and it puts Claude in both the inbox and the calendar. The Free plan does not include it.